**Q: I'd rather not define my tool inputs with a schema library. If I write plain JSON Schema for a Claude tool in TypeScript, do I have to type the handler's input myself?**

No. `betaTool`, a beta helper in the Anthropic TypeScript SDK, accepts plain JSON Schema as `inputSchema` and infers the type of the `input` argument of `run` from it. The import path is `@anthropic-ai/sdk/helpers/beta/json-schema`.

```ts
import { betaTool } from '@anthropic-ai/sdk/helpers/beta/json-schema';

const addTool = betaTool({
  name: 'add',
  inputSchema: {
    type: 'object',
    properties: {
      a: { type: 'number' },
      b: { type: 'number' },
    },
    required: ['a', 'b'],
  },
  description: 'Add two numbers',
  run: (input) => String(input.a + input.b),
});
```

Here `run` carries no type annotation, because the shape of `input` comes from the JSON Schema written above it.